# Troubleshooting: no `advisor_tool_result` blocks from a Claude Managed Agents session

**Problem.** An agent on Claude Platform on AWS has an advisor, meaning a higher-intelligence model that the working model consults for a plan or course correction. The application's logging code looks for `advisor_tool_result` blocks and never records any advice.

**First, rule out the platform.** The advisor is in beta on the Claude API, on Claude Platform on AWS and on Claude Models on Google Cloud (Anthropic managed). The Claude API and Claude Platform on AWS each support it in beta on both the Messages API and Managed Agents, so running the session on AWS is not the cause.

**Next, confirm where the advisor was configured.** Managed Agents does not take the advisor as a tool definition. It belongs to the agent's own configuration, inside the `multiagent` block, with the advisor model in place of the ellipsis:

```
"advisor": {"type": "enabled", "model": ...}
```

Once the agent has this setting, the primary thread of a session is able to consult that model mid-turn.

**Cause.** The logging code expects the wrong format. An `advisor_tool_result` block is how a Messages API response carries advice. Managed Agents sessions do not deliver advice that way.

**Fix.** Read the session's event stream, because Managed Agents sends the advisor's output there as thread events. Keep the `advisor_tool_result` handling only for the parts of the application that call the Messages API with the advisor tool.